**Why does the nightly agent keep starting?**

New sessions can keep appearing on schedule after someone's Google Cloud access has been taken away. With Claude Managed Agents (beta) on Claude Models on Google Cloud (Anthropic managed), that revocation leaves a scheduled deployment active. The fix depends on whether the halt is meant to be final. To hold off scheduled runs and keep the option of manual runs, pause the deployment. To finish the schedule for good, archive it. Whichever you choose, any session already under way continues until you interrupt it with `user.interrupt`.